A physician-turned-founder wants to build an app that listens to an appointment and writes the note, so doctors stop typing late at night. This is ambient scribing, and Anthropic's healthcare solutions page says health startups can use Claude's Developer Platform to build products for medical scribing, chart reviews, and clinical decision support. The page's sample note, with illustrative data, shows what such a product might output. It was "Generated in 47 seconds from 12-minute recording," using the ICD-10 and NPI Registry connectors, and codes the assessment, for example acute bronchitis as J20.9. Before signature it raises two review flags: a medication flag to confirm the benzonatate dosage given the patient's history, and a billing flag to verify that the E/M level matches the documentation. The clinician can then sign, edit, or add an addendum.